**Moving Claude Desktop on 3P data to a new device**

A move to a new device carries your work in Claude Desktop on third-party (3P), the mode that runs on your organization's own inference provider, from one computer to another. The move has two halves. On the old device, you check what an export moves and then export your data. On the new device, you import that data, turn on plugins, skills, and scheduled tasks, and set up local MCP servers.